**`urlPolicy` in the TypeScript SDK**

`urlPolicy` is the browser toolset option (beta) in Anthropic's TypeScript SDK that vets `navigate` URLs. Its value is a function taking a `BetaURLContext` and the URL string and returning `void`. It throws `ToolError` to refuse. Both names are imported from `@anthropic-ai/sdk/helpers/beta/toolsets`. In this example `MyBrowser` extends `BetaAbstractBrowserToolset20260801`, `backend` controls the browser, and `isAllowed` stands in for your rules.

```typescript
import { type BetaURLContext, ToolError } from "@anthropic-ai/sdk/helpers/beta/toolsets";

function isAllowed(url: string): boolean {
  return url.toLowerCase() === "about:blank"; // placeholder rule
}

function urlPolicy(ctx: BetaURLContext, url: string): void {
  if (!isAllowed(url)) {
    throw new ToolError(`blocked: ${url} is not on an allowed host`);
  }
}

const browser = new MyBrowser(backend, { urlPolicy });
```